**`permissionMode` / `permission_mode` (Claude Agent SDK)**

`permissionMode` in TypeScript, spelled `permission_mode` in Python, is the Claude Agent SDK option that controls what the agent can do without approval. It goes in the options object at session start. A session started with streaming input can also change its mode while running. In TypeScript the setter is a method on the object that `query()` returns, called `session` here:

```typescript
await session.setPermissionMode("acceptEdits");
```